Java/Kotlin target 17 is the language target used in the Zoom Meeting SDK sample, according to the Android setup notes in the React Native Meeting SDK skill of the partner-built Zoom plugin (GitHub repository anthropics/knowledge-work-plugins). The notes list it among observed setup details from the sample, and they tell developers always to verify such details against their own app's React Native/Gradle/Kotlin compatibility matrix.